**Working directory still exists, but Claude Code can't read it**

A permissions change can make your current folder unreadable without removing it. When you run `claude` there, Claude Code doesn't claim the folder was deleted. It names the error code it hit and asks you to launch from somewhere else. With the code `EACCES`, for example, the output reads `Can't read the current directory (EACCES). Start Claude Code from a different directory.` Any read failure not caused by deletion or a move uses this code-naming form.